Who should run the agent loop? That question divides the two ways of building on Claude Platform, the service that lets code call the Claude models also used in claude.ai and Claude Code. A team that wants to operate the loop itself builds on the Messages API. A team that would rather hand off the loop, along with the tools and the sandbox, chooses Claude Managed Agents.